**Can Claude find the recurring complaints in a big pile of customer feedback?**

*I have hundreds of support chats, a survey export and some interview notes. Reading it all would take me a week. Can Claude help?*

Yes. Give Claude the support conversations, the NPS (Net Promoter Score) survey responses and the interview notes together. It reads everything at once, identifies themes and pain points that recur across hundreds of comments, and connects what appears in one source to what appears in another. It then synthesizes the findings into data workbooks, such as an Excel file, so that qualitative feedback becomes something you can act on. Claude does the exhaustive reading and sorting, and your time goes to improving the user experience.